A second turn with Claude from Go resends everything said so far, and the application is the party that stores it. With the Anthropic Go SDK, the earlier response is converted and appended, the new user text follows, and the longer history goes out again:

```go
messages = append(messages, message.ToParam())
messages = append(messages, anthropic.NewUserMessage(anthropic.NewTextBlock("My full name is John Doe")))

message, err = client.Messages.New(context.TODO(), anthropic.MessageNewParams{
	Model:     anthropic.ModelClaudeOpus5_6,
	Messages:  messages,
	MaxTokens: 1024,
})
```

The variable `messages` has the type `[]anthropic.MessageParam`, and `ToParam()` is what lets a reply join it.